**Worked example: from 14 models to 11**

How many models can run async tools in Claude Managed Agents? The beta feature, which lets an agent keep responding while a slow tool call is in progress, has two answers, and counting by model family shows how they relate.

Start with the Claude API and Claude Models on Google Cloud (Anthropic managed), which share one list:

| Family | Supported versions | Count |
| --- | --- | --- |
| Claude Fable | 5.2, 5.1, 5 | 3 |
| Claude Mythos | 5.2, 5.1, 5 | 3 |
| Claude Opus | 5.6, 5.5, 5, 4.8 | 4 |
| Claude Sonnet | 5.6, 5.5, 5 | 3 |
| Claude Haiku | 5.5 | 1 |

The counts add up as 3 + 3 + 4 + 3 + 1 = 14.

For Claude Platform on AWS, remove the Mythos row. Claude Mythos 5, Claude Mythos 5.1 and Claude Mythos 5.2 work with async tools on the first two platforms but are absent from the AWS list. The other four rows stay unchanged, and 14 − 3 = 11.

Two entries in the table stand alone. The Opus row is one longer than the Fable, Mythos and Sonnet rows because of Claude Opus 4.8, the single supported model that predates the Claude 5 generation. The Haiku row holds just Claude Haiku 5.5, since no other Haiku model is listed. Neither entry depends on the platform: Claude Opus 4.8 and Claude Haiku 5.5 support async tools on the Claude API, on Claude Models on Google Cloud (Anthropic managed) and on Claude Platform on AWS.